Jeff Rubin of Syracuse University used Claude to redesign a practice exam for his class. In the new version, students get a term and have to type in a definition. Claude grades the response based on the actual words Rubin said during class, then tells students what they got right and where they could be stronger. Rubin reported that scores on the real exam came out 12 points higher than they had ever been. His conclusion: "The problem wasn't the tool. It was how I was using it."